**`CLAUDE_CODE_USE_POWERSHELL_TOOL`**

`CLAUDE_CODE_USE_POWERSHELL_TOOL` set to `1` turns on Claude Code's PowerShell tool, the preview feature through which Claude runs PowerShell commands natively. The variable can be set in the environment or in the `env` block of `settings.json`:

```json
{
  "env": {
    "CLAUDE_CODE_USE_POWERSHELL_TOOL": "1"
  }
}
```

On Linux, macOS and WSL the tool additionally requires PowerShell 7 or later, with `pwsh` on the `PATH`.